The next-steps decision tree is how the nda-review skill in Anthropic's commercial-legal plugin (claude-for-legal repository) tells Claude to end an NDA triage. The tree follows `## Outputs` in the plugin's CLAUDE.md, with options customized to what the triage just produced. Five default branches exist: draft the X, escalate, get more facts, watch and wait, and something else. The skill calls them "a starting point, not a lock-in," and the lawyer picks among the options.